A company, an individual or a third party that needs infrastructure for its own Model Context Protocol (MCP) deployment is asking for something that the MCP Infrastructure Working Group lists as out of scope. The same exclusion applies to questions of protocol design, SDK design, release decisions, website content and other groups' roadmaps, none of which the Infrastructure WG handles.